A leaked setup token gives its holder a say over the certificate authorities (CAs) of a Claude Enterprise MCP tunnel: up to the moment of revocation, that person can add a CA or revoke one. Revocation ends the ability to make such changes but does not reverse an addition. Any CA added with the token remains active, which is why the engineer and an Owner go on to check the tunnel's certificates and tokens after the revoke.